Widening a `created_at` window will not surface a consent event that was stored with no organization attached. The Compliance API Activity Feed withholds such events regardless of when they were recorded, and returns only those carrying an `organization_id`. This rule concerns the two consent activity types, `user_consent_recorded` and `user_consent_revoked`.